Dividing a stock's price by consensus earnings per share (EPS) gives forward P/E, the valuation metric defined in the final step of an LSEG equity research workflow. Valuation metrics appear in the report alongside a table of consensus estimates, a summary of historical financials, price performance, the macro backdrop and a summary of the investment thesis. This step, "Synthesize the Report", is the seventh in the `/research-equity` command of the partner-built LSEG Financial Analytics Plugin.